**Q: Am I right that Review Replies for Etsy treats a 3 star review as a bad one, and that it writes to the buyer privately as well?**

Yes on both counts. The plugin's `handle-bad-review` skill is meant for a seller who got a 1, 2 or 3 star review, so three stars falls within its range. It also applies when a seller is upset about a review. The Claude marketplace listing for Review Replies for Etsy says the skill answers a negative or unfair Etsy review calmly, and it produces two pieces of text: a public reply and a private message to the buyer.